### Wiring up the Reject button

*Hi all, first week with Claude Managed Agents! My TypeScript app shows a prompt whenever a custom tool call arrives with `evaluated_permission` set to `"ask"`. If the person says no, should I send back a tool result reading "user declined"?*

No result is sent. A rejection takes exactly one event, a `user.tool_confirmation` whose `result` is `"deny"` and whose `tool_use_id` is the ID of the `agent.custom_tool_use` event:

```typescript
await client.beta.sessions.events.send(session.id, {
  events: [{ type: "user.tool_confirmation", tool_use_id: event.id, result: "deny" }],
});
```

After that, your handling of the call is over. Leave the tool unexecuted and skip `user.custom_tool_result`, which follows a confirmation only when the person approved. The same `"deny"` answer is the right one when nobody is watching the run.